# Troubleshooting Claude Tag request triage in Slack

**Claude still gives the old answer after a runbook update.** The runbook is the team's set of standing answers. First confirm that the change was made where it lives: the document was edited, the **Channel instructions** field was edited and saved, or the pull request was merged in the skills repository. Then retest in a new thread. An ongoing thread retains the instructions and skills it began with.

**Claude can't read the runbook document.** Two things must both be true. An admin has connected the app that holds the document, and the connection's account can see that document. Ask `@Claude what can you access from this channel?` to check the channel's connections. An admin can add one that is missing.

**Claude replies to posts the team wanted to handle itself.** Claude Tag reads a channel's untagged messages and answers some of them on its own. In **Channel instructions**, on the channel's Configure page, spell out the cases to leave alone just as explicitly as the answers.

**Requests posted without a mention go unnoticed.** Look at the message that scheduled the weekly rollup. The phrase "including posts that didn't tag you" is what makes the summary sweep in unmentioned requests:

```text
@Claude every Friday at 3pm, post a summary of this week's requests: how many, top themes, and anything still unrouted, including posts that didn't tag you.
```

**`!fork` won't move a request to another team's channel.** The `!fork` command, sent from inside a thread, starts a new thread in the channel you name. That channel has to be public, and both you and Claude have to be in it.